Beatriz owns a Claude Enterprise organization whose tenant approved Microsoft 365 access early on. Searching works well, but Claude can't send email or post in Teams for anyone. The early approval is the likely cause. Write tools in the Microsoft 365 connector, which let Claude send messages and create or update content, rely on additional Microsoft Graph scopes.

If a tenant consented before write tools or the Teams write tools launched, a Microsoft Entra Global Administrator needs to review and approve the updated permission set before write tools activate. That approval happens in the tenant's Enterprise Applications consent flow.

Consent alone isn't sufficient, because write tools must also be enabled for the Claude organization. Beatriz goes to Organization settings > Connectors, finds "Microsoft 365," and chooses a setting for each write tool, such as Needs approval or Blocked.